`examples/` is where the Claude Agent SDK for Python keeps its `SessionStore` reference adapters for S3, Redis and Postgres; they are deliberately left out of `src/`. That placement keeps heavyweight optional dependencies out of the SDK package. The adapters are still tested: the SDK's test suite imports and exercises them to show that the `SessionStore` protocol, which stores session transcripts, generalizes beyond the in-memory default. Each adapter passes the full 13-contract conformance suite, although none is packaged or maintained as production code.